**Does `fileSource` want the filename or the local path?**

*I tried `.fileSource("/path/to/doc.pdf")` on the document builder in the Claude Java SDK, figuring it would read the file for me.*

Neither one. `.fileSource(...)` on `DocumentBlockParam.builder()` takes the ID of a file already uploaded through the Claude Files API. A message refers to the file by that ID. The local path belongs in the earlier upload call, `client.files().upload(...)`, whose returned `FileMetadata` exposes the ID through `id()`:

```java
import com.anthropic.models.messages.DocumentBlockParam;

// meta is the FileMetadata returned by client.files().upload(...)
DocumentBlockParam doc = DocumentBlockParam.builder()
    .fileSource(meta.id())
    .build();
```

The import is under `models.messages`, whereas the upload classes live in `com.anthropic.models.files`. Using `client.files()` without a beta header needs SDK 2.56.0 or later, and a message pointing at an expired file fails.